Building a fresh client inside every web request handler or background job gives each of those clients a separate HTTP connection pool. In the Anthropic Ruby SDK the pools are per instance, with 99 as the default size of each one. In most settings the recommended pattern for calling the Claude API from Ruby is different: the application creates one instance and keeps using it. That instance is an `Anthropic::Client`.